**The API tells Terraform a service account is "not found", though I'm sure it exists. Did somebody remove it?**

Not necessarily, because missing permissions look the same. On the Claude API, service accounts, workspace service accounts and federation resources come back as "not found" to the Anthropic Terraform provider in two permission cases:

- The federation profile or login doesn't have the `org:admin` scope.
- The login does have `org:admin`, but the person behind it has stopped being an organization admin.

API keys behave differently: a key receives a clear refusal instead of "not found". If you're on a federation profile or a login, check its scope first, and for a login, confirm that the person is still an organization admin.